**Pointing an MCP completion request at a prompt**

To ask for completions on an argument of a prompt, a Model Context Protocol (MCP) client on version 2026-07-28 fills the `ref` parameter of `completion/complete` with an object whose `type` is `"ref/prompt"`. The object must also give the prompt's `name` and may add a `title` string. For a prompt called `code_review`, the value of `ref` is:

```json
{
  "type": "ref/prompt",
  "name": "code_review"
}
```

The schema names this shape `PromptReference`.